**My Zoom App shows up in the meeting sidebar, the main client panel and Team Chat. Can I count on the same SDK calls working in all of those places?**

No. A Zoom App can load in several surfaces of the Zoom client, called running contexts (`inMeeting`, `inMainClient` and `inChat` among them), and not every Zoom Apps SDK API is available in each one. The running-contexts guide of the zoom-apps-sdk skill, in the partner-built Zoom plugin for Claude in the anthropics/knowledge-work-plugins repository, says to check at runtime:

```javascript
const { supportedApis } = await zoomSdk.getSupportedJsApis();
```

The returned `supportedApis` list holds the names of the APIs the app can use where it is loaded. Test it with `includes()` before offering a feature that depends on a particular API.